**Adding a comment after tool results: when the Claude API disallows it**

Appending a question after a tool's output is fine when answering an ordinary client-side tool call. The same message shape is invalid if the waiting call came from Claude's code in a code execution container:

```json
{
  "role": "user",
  "content": [
    {
      "type": "tool_result",
      "tool_use_id": "toolu_01",
      "content": "[{\"customer_id\": \"C1\", \"revenue\": 45000}]"
    },
    { "type": "text", "text": "What should I do next?" }
  ]
}
```

Removing the `text` block leaves only `tool_result` content and fixes it. This is a message formatting restriction of programmatic tool calling, the feature that has code invoke tools and requires `code_execution_20260120` or newer.